**Q: To get alts as a share of the household, doesn't alts-brief just add the fund NAVs to the liquid balance and divide?**

Not when it can avoid it. The alts-brief skill in Anthropic's Claude for Financial Advisors plugin prefers allocation or exposure percentages reported by the connected platform. An alts net asset value (NAV) and a liquid balance may be valued as of different dates, and a platform-computed percentage is the defensible number. When figures must be combined, whether an alts NAV onto a liquid balance or one fund's NAV onto another's for an alts total, the brief names the values and as-of dates it used and presents the result as approximate. Where those dates differ, it calls the result an estimate valued as of different dates, never a value at one date.